**Q: I've got remote participants' video showing in my Zoom Video SDK app on Windows. I assume viewing their screen shares is the same subscription code, right?**

No, that assumption is mistaken. The video-sdk/windows skill in the Zoom plugin flags screen share subscription in the Zoom Video SDK for Windows as "DIFFERENT from video!", so you shouldn't expect your video subscription logic to carry over unchanged. The skill gives remote screen shares their own example, `examples/screen-share-subscription.md`, and lists it first for this task. After that, it suggests reading the SDK Architecture Pattern for the event-driven approach, followed by `examples/video-rendering.md` so you can compare share subscription with video subscription.